A finance lead heard from a colleague about a report she has not used before and asks Claude to run it, but its name appears nowhere in the built-in lists.

The tres-report-create skill of the TRES Finance plugin for Claude Code expects this, because an organization's catalog evolves. It treats the `availableReportTypes` query as the source of truth: that query lists every report the organization supports, including ones missing from the skill's tables.

```graphql
query { availableReportTypes { name exportType entitiesType llmDescription } }
```

When a requested report has no row in the tables, Step 1b of the skill tells Claude not to guess. Claude instead discovers the trigger from the live GraphQL schema, using the introspection tools of the tres-mcp MCP server, such as `introspect` for argument names and types.